Control over which saved login Claude Duet uses stays with the user on every request. When Claude Duet asks to sign in somewhere, the user is shown the site in question and either picks a login for it or refuses. That decision is made inside the 1Password password manager, and the per-request approval is part of how the 1Password connector for Claude Duet works.